Ports 60080 through 60089, both included, are the default proxy range of a Windows install of the Anthropic Sandbox Runtime (srt), written `[60080, 60089]`. The range is given with `windows-install --proxy-port-range`, and the loopback PERMIT filter in WFP covers that range and no other ports. The JS proxies therefore have to bind within the same bounds. The configuration key that tells them where to bind is `windows.proxyPortRange`, a `[low, high]` pair that must be identical to the installed range.